**When I use the cookbook's `send_query`, should I still call the display helpers myself to see progress and the final answer?**

You don't need to. `send_query` is the reusable async function in the `observability_agent/agent.py` module of the Claude Cookbook observability agent notebook (September 12, 2025), built on the Python Claude Agent SDK. It imports the shared visualization helpers from `utils.agent_visualizer` and uses three of them internally:

- `reset_activity_context()` is called automatically at the start of each query.
- `print_activity()` gives real-time feedback during execution.
- `display_agent_response()` renders the final result, controlled by the `display_result` parameter.

An import and one call are enough:

```python
from observability_agent.agent import send_query

result = await send_query("What's the current CI status for facebook/react?")
```